Clients of a tool that reviews architectural specifications are asked to paste their own Claude API keys into a settings form, so that each firm pays for the reviews it orders. The developer wants a proper approval step instead.

Claude Platform OAuth offers one through the `billing:attribution` scope. It requests a connection that lets the app bill a customer's Claude organization for the Claude API requests that the customer directs the app to make. The `scope` parameter of the authorization request takes one of two values:

```
billing:attribution
billing:attribution offline_access
```

The second form also gives the app a refresh token. An older scope, `org:billing_attribution`, is deprecated, so new code uses `billing:attribution`. Claude Platform OAuth is a Beta Service: endpoints, parameters, and behavior can change, and it might not be suitable for production use.